**Connectors, IP allowlist and Bundle endpoints in Anthropic Go SDK 2.20.0**

Version 2.20.0 of the Anthropic Go SDK (anthropic-sdk-go), released on 2026-12-09, extended the Admin API with three resources: Connectors, Connector Requests and Connector Request Blocks. It also added support for two operations on the IP allowlist, namely reading it and replacing it. For Claude Tag Bundles, the release added repositories endpoints and plugins endpoints.